`claude --bg`, the background launch of a Claude Code session, cannot be combined with `-p` or `--print`. From v2.1.198, that combination was rejected with an error. The same release made `/login` run in agent view, where it opens the sign-in dialog. Agent view is the research-preview screen, opened with `claude agents`, for dispatching and managing background sessions.